**Try again** is the first button to use when Claude Platform's Verification Portal reports “Couldn’t verify access” as you link an AWS account, Google Cloud project or Azure subscription. Let a minute pass before clicking it, since the cloud may need that much time to apply the setup. A second failure sends you to the likely causes that the portal prints beneath the message, which you should check one by one. **Back to instructions** brings the setup up again if you need to review it.